**What is /eval-builder in Claude Code, and when did it come out?**

Anthropic announced `/eval-builder` on December 14, 2026, as a beta feature in Claude Code. It is a slash command that shows which of your past bugs `/code-review`, the Claude Code command for reviewing code, would have caught. The purpose is tuning: once a team can see which earlier bugs `/code-review` finds and which it misses, the team can adjust the review rules to match. At the time of the announcement, the beta was available for eligible Claude subscriptions.